**Q: Cheapest experiment to learn whether a suspicious chunk of my Claude API prompt matters?**

A two-cell ablation. Run your eval on two variants: the cleaned prompt opener alone, and the cleaned opener plus the suspect block. Compare cost and your quality gate, the pass criterion held fixed for the search. In one measured case testing a forced-reasoning ritual, the two cells landed within 2% on cost and tied exactly on the held quality gate, so the ritual was not load-bearing. Two cautions apply. The verdict was dead weight at the scale the test could detect, not proof of zero effect. A partial-credit diagnostic also moved between the cells, so the tie held for the gate metric specifically.